**I remember reading that about a third of Zocdoc appointments happen within two days of being booked. Did I get that right?**

You did. Zocdoc's plugin listing in the Claude marketplace states: "One in three appointments take place within 48 hours of booking." The 48 hours are counted from the time of booking to the appointment itself. The figure is the listing's claim about a share of appointments, so it does not mean that every booking leads to a visit that soon. The Zocdoc plugin lets you see open appointments in your Claude chat, so you can check the available times before you book.